A retail chain's endpoint administrator configures Claude Desktop through the Admin Console. She has a checklist of six settings for the app's built-in browser and wants to know how the console treats each one before she plans the rollout.

The six managed-configuration keys for third-party (3P) deployments fall into two groups. In Admin Console organizations, three are set automatically:

- `builtinBrowserDefaultDomainPolicy`, the default site policy for Claude
- `builtinBrowserAllowedDomains`, the sites Claude may use when that policy is `block`
- `builtinBrowserBlockedDomains`, the sites Claude may not use

The other three are not available in the Admin Console:

- `builtinBrowserDataImportEnabled`, for importing cookies from other browsers
- `builtinBrowserSignInCodesEnabled`, for one-time sign-in codes
- `builtinBrowserClientCertificateHosts`, for sites allowed a client certificate

Her plan should not count on the console for cookie import, sign-in codes, or client certificates.